# Review Checklist for a Zoom GraphQL Client

This checklist draws on the patterns in the GraphQL reference of the partner-built Zoom plugin for Claude (anthropics/knowledge-work-plugins). It applies to code that calls Zoom's GraphQL API, which is in beta.

**Request shape.** The call is a POST to `https://api.zoom.us/graphql` with a JSON body containing a `query` string. In cURL the two headers are `Authorization: Bearer ${ACCESS_TOKEN}` and `Content-Type: application/json`, and a minimal body is:

```bash
-d '{"query": "query { users(first: 10) { edges { node { id email } } } }"}'
```

**Paging fields.** Pagination is cursor-based, meaning that each request continues from a marker returned earlier. A paged query passes `after` and asks for `pageInfo`:

```graphql
query PaginatedUsers($cursor: String) {
  users(first: 100, after: $cursor) {
    edges {
      node {
        id
        email
      }
      cursor
    }
    pageInfo {
      hasNextPage
      endCursor
    }
  }
}
```

**Loop state.** To gather every page, the reference's JavaScript function `fetchAllUsers` begins with `cursor = null` and `hasNextPage = true` and repeats under `while (hasNextPage)`. After each query for `users(first: 100, after: $cursor)`, it runs these lines, and it stops once `hasNextPage` is false:

```javascript
allUsers.push(...result.users.edges.map(e => e.node));
hasNextPage = result.users.pageInfo.hasNextPage;
cursor = result.users.pageInfo.endCursor;
```

**Error check.** The reference's `safeQuery` function inspects the parsed JSON before it hands anything back. If the `errors` array has entries, the first one is logged by message and code and then thrown; otherwise the function returns the data:

```javascript
const result = await response.json();

if (result.errors && result.errors.length > 0) {
  const error = result.errors[0];
  console.error(`GraphQL Error: ${error.message}`);
  console.error(`Code: ${error.extensions?.code}`);
  throw new Error(error.message);
}

return result.data;
```